Carlos wrote a script that looks at requests from his team's Claude Code sessions. It queries a slow inventory system and sometimes needs 45 seconds, and his small server struggles when dozens of copies run together.

His script runs as the request hook of the self-hosted Agent Proxy, and three environment variables govern it. `SELF_HOSTED_AGENT_PROXY_HOOKS_DIR` gives the hooks folder as an absolute path, with no default. `SELF_HOSTED_AGENT_PROXY_HOOK_TIMEOUT_SEC` is how long one run may take: `30` by default, in whole seconds from 1 to 240. `SELF_HOSTED_AGENT_PROXY_HOOK_MAX_PROCESSES` is how many runs may be in progress at once: `64` by default, from 1 to 1024.

```bash
export SELF_HOSTED_AGENT_PROXY_HOOKS_DIR=/etc/agent-proxy/hooks
export SELF_HOSTED_AGENT_PROXY_HOOK_TIMEOUT_SEC=60
export SELF_HOSTED_AGENT_PROXY_HOOK_MAX_PROCESSES=16
```

An invalid setting, or a hooks folder the proxy can't use, makes `claude self-hosted-agent-proxy run` exit with status 2.